In California and several other states, disrupting someone's likely future business gains is actionable only if the conduct is "independently wrongful": there must be a separate wrongful act beyond the interference. Anthropic's litigation-legal plugin attaches that caveat to a five-element baseline covering an economic relationship with probable future benefit, the defendant's knowledge of it, intentional and wrongful (independently tortious or unlawful) acts designed to disrupt, actual disruption, and damages. Sourced to Restatement (Second) of Torts § 766B and subject to jurisdictional confirmation, this is the claim-chart skill's template for tortious interference with prospective economic advantage.